The `stream` parameter turns on tool runner streaming in only two of Claude's SDKs. Python passes `stream=True` and TypeScript passes `stream: true` when creating the runner, the beta helper that executes tools in a loop. C#, Java and Ruby build the runner without any stream parameter and call a method on it afterward:

| SDK | How streaming is requested |
| --- | --- |
| Python | `stream=True` at creation |
| TypeScript | `stream: true` at creation |
| C# | `runner.Streaming()` |
| Java | `runner.streaming()` |
| Ruby | `runner.each_streaming` |